**`anthropic~=1.0`, `^1.0` and the other ways to require 1.x**

`anthropic~=1.0` is the compatible-release form of the requirement for version 1.x of the Claude API's Python SDK, and Poetry expresses the same style as `^1.0`. A dependency file written with ranges uses `anthropic>=1,<2` instead. One that pins exact versions uses `anthropic==` followed by the latest published 1.x release. Rewriting the requirement is a mandatory part of leaving 0.x, and the form chosen should be the one the file already follows.